**Deleting a memory store with a `gcloud` access token**

With a Google Cloud project, a workspace ID and an access token printed by `gcloud auth application-default print-access-token`, a developer can irreversibly remove a memory store, along with its memories and memory versions:

```bash
curl https://claude.googleapis.com/v1/projects/$ANTHROPIC_GOOGLE_CLOUD_PROJECT/locations/global/workspaces/$ANTHROPIC_GOOGLE_CLOUD_WORKSPACE_ID/invoke/v1/memory_stores/$MEMORY_STORE_ID \
    -X DELETE \
    -H 'anthropic-version: 2026-10-21' \
    -H 'anthropic-beta: agent-memory-2026-07-22' \
    -H "Authorization: Bearer $(gcloud auth application-default print-access-token)"
```

That command is how Claude's beta Delete a Memory Store endpoint is invoked on Google Cloud (Anthropic managed).